**If I hook Claude up to my email and calendar, do I have to redo it in each chat? And can it change things?**

You set it up once. The feature is called Connectors, found in Claude's + menu, and it lets Claude read and act in apps you already use, such as email, calendar, drive, chat and CRM. After you turn a connector on, every conversation can search that app and quote from it. Writing back is conditional: Claude does so only where you allow it. A directory of connectors is available to browse if you want to see what you can connect.